**`BetaBrowserToolUseBlock`**

`BetaBrowserToolUseBlock` is a union type in the Claude platform's beta Messages API that covers 31 block types for calls to the browser toolset. Its members include `BetaBrowserNavigateToolUseBlock` and the blocks for `list_tabs`, `new_tab`, `switch_tab`, `close_tab`, `read_page`, `get_page_text` and `read_console`. The API reference writes the union this way:

```
BetaBrowserToolUseBlock = BetaBrowserNavigateToolUseBlock or BetaBrowserListTabsToolUseBlock or BetaBrowserNewTabToolUseBlock or 28 more
```